The 30-day retention setting on a workspace is what allows Claude API calls to a model that requires data retention. Call the model from a workspace that has this setting enabled. Its scope is wider than the one model that needed it: the setting covers the requests that the workspace sends to every model.